# Case Study: One Python Codebase, Three Kinds of Claude API Caller

An issue-tracking team adopted OpenTelemetry and found three places in their Python code that talked to the Claude API. Each got its own treatment.

**The web handler** used the Anthropic Python SDK. To connect its Claude API spans to the team's traces, they moved the SDK call inside a span that the handler opened.

```python
from opentelemetry import trace

tracer = trace.get_tracer("my-service")

with tracer.start_as_current_span("summarize_issues"):
    message = client.messages.create(
        model="claude-opus-5-6",
        max_tokens=1024,
        messages=[{"role": "user", "content": "Summarize the open issues"}],
    )
```

**The older batch worker** assembled HTTP requests by hand. Because no SDK was involved, the team had to inject the active span's trace context into the request headers themselves. The final line adds the `traceparent` header to the dict, which the worker then sends with its request.

```python
import os

from opentelemetry.trace.propagation.tracecontext import TraceContextTextMapPropagator

headers = {
    "x-api-key": os.environ["ANTHROPIC_API_KEY"],
    "anthropic-version": "2026-10-21",
    "content-type": "application/json",
}
TraceContextTextMapPropagator().inject(headers)
```

**The warm-up routine** made throwaway calls that nobody wanted to see spans for. It received a separate client with spans switched off in the constructor, a setting that covers that one client only.

```python
from anthropic import Anthropic

quiet_client = Anthropic(open_telemetry=False)
```

The handler and the worker illustrate the two available ways of linking Claude API spans to an application's traces: calling the SDK within your own span, or supplying the trace context in headers when the SDK is absent.